**Q: Twilio plugin for Claude Code. Just SMS, right?**

No, it reaches well beyond text messages. Its listing on the Claude plugin marketplace names four messaging channels that developers can send through: SMS, WhatsApp, RCS and Twilio Email. On the voice side, the listing says the plugin supports placing calls and receiving them, and it also covers building voice AI agents. A developer working in Claude Code on an app that sends WhatsApp messages and answers phone calls could therefore use the same Twilio plugin for both pieces of work.